The contractor who wired Claude into a veterinary clinic's appointment-reminder tool finished her engagement last spring. Her account is gone, yet the reminders still go out every morning on the secret she created, and the clinic's new developer wonders why.

That secret is a legacy workspace key, one of the three types of Developer API key on Claude Platform. It was created with **Linked account** set to **Not linked**, so it acts as no one. A workspace key keeps working after the people who set it up have left, and its lifetime follows the workspace it was created in.

Replacing it provides better security and observability. Personal keys and service account keys are tied to an identity and don't outlive their owner. If the unattended reminder job must keep using a key, a service account key fits, because it doesn't stop working when one person leaves.